**Q: What stops a symlink or a sneaky glob pattern from getting the Claude Cookbook scheduled reviewer to read outside the repo?**

Its `deny_reads_outside_repo` PreToolUse hook does. This Python Claude Agent SDK callback sees every `Read`, `Grep` and `Glob` call and takes the call's `file_path` or `path`. It anchors a relative path at the repository and resolves it, symlinks included. A path that lands outside is denied, so a `Read` through an in-repository link pointing elsewhere fails.

`Glob` patterns get a second check. The hook denies any pattern that starts with `/` or `~`, carries a `..` segment, or contains a `{` brace, because the segment check can't reason about brace syntax. The test on the `pattern` string is:

```python
pattern.startswith(("/", "~")) or "{" in pattern or ".." in pattern.split("/")
```